**Code review: prompt caching and cost estimates in a Python chat service on Claude**

```python
client = anthropic.Anthropic()

response = client.messages.create(
    model="claude-opus-5-6",
    max_tokens=1024,
    cache_control={"type": "ephemeral"},
    system="You are a helpful assistant that remembers our conversation.",
    messages=history,
)
print(response.usage.model_dump_json())

CACHE_READ_MULTIPLIER = 0.1  # applied to every model
```

**The request: approved.** A top-level `cache_control={"type": "ephemeral"}` is the automatic form of prompt caching in the Messages API, which reuses an already processed prompt prefix. It suits a `history` list that grows every turn. Dumping `response.usage` as JSON shows the token usage of each call.

**Scope of the cache: a note.** The cached prefix runs through `tools`, `system` and `messages`, in that sequence, and includes the block where the breakpoint sits. If the service later needs exact control over where that prefix ends, switch to explicit cache breakpoints by putting `cache_control` on individual content blocks.

**The constant: change requested.** No single multiplier describes cache hits and refreshes, because the rate relative to base input varies by model:

* 0.025x on Claude Fable 5.2, Claude Mythos 5.2, Claude Fable 5.1 and Claude Mythos 5.1
* 0.05x on Claude Opus 5.6, Claude Opus 5.5, Claude Sonnet 5.6 and Claude Sonnet 5.5
* 0.1x, the standard rate, on every other model

This service calls `claude-opus-5-6`, so the constant overstates its cache read cost by a factor of two. Please look up the rate per model. Claude Haiku 5.5 also needs a prompt-length check: hits cost $0.01 per million tokens for prompts up to 100,000 tokens and $0.05 for prompts over that size, against base input of $0.10 and $0.50.